**`text` and `tool_use` only: the shape of a non-Claude turn**

`text` and `tool_use` are the content types that an assistant message from a non-Claude model should hold when it joins a conversation using preserved thinking on the Claude API. The message carries no `thinking` blocks, it goes after the existing history, and everything before it stays untouched. A turn built this way leaves the earlier Claude thinking blocks valid for replay. Thinking that Claude Fable 5.1 mints on later turns, after the non-Claude reply, stays valid as well.